A code reviewer on a game studio's tools team, Dario, keeps flagging a colleague's pull request. The team writes Python keyword arguments with underscores, yet the code that describes a Claude tool as read-only uses mixed capitals. The colleague fears that renaming it will break something.

With the Python Agent SDK's `ToolAnnotations` class, which holds behavioral hints passed as the `annotations` argument of `tool()`, each hint has a camelCase and a snake_case spelling. Either one works for setting a hint, so these two objects are equivalent:

```python
from claude_agent_sdk import ToolAnnotations

a = ToolAnnotations(readOnlyHint=True)
b = ToolAnnotations(read_only_hint=True)
```

One condition needs checking before the rename: the snake_case names require Python Agent SDK 0.2.140 or later. The free choice also covers setting only. Reading a hint back depends on the installed `mcp` version, with `.readOnlyHint` on 1.x and `.read_only_hint` on 2.x.